If a developer finds an agent paused in self-hosted Claude Managed Agents, the ability to resume it depends on who paused it. Update rights usually suffice for both pausing and resuming. They aren't enough when an administrator paused the agent, or when risk detection, the feature that flags risky sessions, did so: then resuming takes an administrator. Risk detection's pausing is called automatic pause, which only an administrator can enable. Sessions count toward it when they're **High risk**, undismissed, and created within the last 24 hours.